**Our old chat export groups by `organization_id`. Keep it?**

*A pipeline written a while back tags Compliance API chat and project records by their `org_...` value. It still runs. Is that the right field for attaching organization names?*

Switch to `organization_uuid`. On chat and project records, the `org_`-prefixed `organization_id` is deprecated in favor of that field.

`organization_uuid` appears on Activity Feed, chat, project, and session records, and it holds the same value as the `uuid` from List organizations. You can join the two fields directly and read `name` from the organization record. The prefixed `organization_id` found on Activity Feed, chat, and project records does name the same organization, only in a different form, so the move changes your join key and not which organization a row belongs to.